**The agent isn't tied up while its program executes**

After writing a program that coordinates many agents, an agent in the Claude Managed Agents beta doesn't have to wait for it: it may keep working, or finish its turn. The server carries out the program in the background, and you can watch from outside by following the session's event stream or by listing, reading and streaming the session thread that every participating agent works in. This background execution is called a workflow run, part of dynamic workflows. Amazon Bedrock lacks the `multiagent_20261001` type that runs require.